**Q: I'm adapting the NVIDIA OpenShell sandbox quickstart for Claude Managed Agents, and my agent needs a few command-line tools the demo doesn't ship with. I figured I'd delete `USER sandbox` from the Dockerfile so it runs as root and has fewer permission headaches. That works, right?**

No, keep that line. OpenShell, NVIDIA's open source runtime for agents, refuses to run a workload as root, so `USER sandbox` has to stay in the `Dockerfile`. The way to give the agent more tools in this quickstart (in `anthropics/claude-quickstarts`) is to add them as packages in the `Dockerfile`. After editing it, restart `./start.sh`, which rebuilds the `shs-openshell` image, and then create a new session.